An infrastructure engineer's team already runs its own copy of a web-scraping service on company servers. A colleague wants to use that service from Claude Code, and the engineer asks whether the plugin can talk to their own deployment or whether it has to go elsewhere.

The Firecrawl plugin for Claude Code supports self-hosted Firecrawl instances, meaning copies of Firecrawl that a team runs itself. The way to connect one is custom API endpoint configuration: the plugin is configured with the API endpoint, or address, of the team's own instance. This support appears in Firecrawl's listing in the Claude plugin marketplace, the same listing that describes the plugin's scraping, crawling, site mapping and web search. The engineer's answer to the colleague is therefore yes.